**Decision guide: does a task fall within the scope of Confident AI Client?**

The Claude marketplace lists a plugin called Confident AI Client, at claude.com/marketplace/plugins/confident-ai-client. Three questions help to compare a task with the scope that its listing states.

**Is the task about Confident AI?** The plugin's skills are for managing resources that belong to Confident AI. When the listing mentions projects or API keys, it means Confident AI projects and Confident AI API keys.

**Does the task involve one of the resources that the listing names?** Six are named, and they can be read in three pairs:

- Organizations and projects
- Members and roles
- Governance policies and API keys

A team that wants to manage the members and roles in Confident AI has a task within the stated scope. So does a team that wants to manage its Confident AI governance policies or API keys.

**Is the work meant to be done through code?** The listing says that the skills manage these resources programmatically. The tool that it names for this is the Confident AI Admin SDK, a software development kit identified as `confidentai`.

When all three answers are yes, the task matches what the Confident AI Client listing describes: skills for managing Confident AI's organizations, projects, members, roles, governance policies and API keys with the `confidentai` Admin SDK.